Upgrading the Claude apps gateway server is not always enough for a policy's `desktop` setting to be dependable, because the Claude Desktop app on members' machines must be new enough to read it. Claude Desktop's managed configuration reference shows, key by key, which release first does so. Two keys call for Claude Desktop 1.37937.0 or later on the client side plus Claude Code v2.1.260 or later on the gateway server: `userPluginUploadsEnabled` and `userPluginMarketplacesEnabled`.